**Q: After upgrading the Anthropic Java SDK, one of my tool classes gets rejected. Did a release tighten the rules?**

A: Version 2.64.0 is the one to look at. Released on 2026-09-18, it made the Anthropic Java SDK client reject tool classes and output classes that are uninstantiable, so check whether your class can be instantiated. The same change added `BetaRunnableTool`.

Version 2.64.0 also gave the tool runner a `compactBeforeNextTurn()` method. For rate limits, it added `group` with a `display_name` and deprecated `group_type`, which matters if your code still reads the older field.